**Unreadable, unkept, unchanged: data under an unavailable customer-managed key**

On Claude Platform, a workspace can be encrypted with a customer-managed key (CMEK), which the organization keeps in AWS KMS, Google Cloud KMS or Azure Key Vault. Access comes through Enterprise Frontier Safeguards (in beta) or Enterprise Data Controls. When the workspace can't use that key, "the data is affected" covers several separate outcomes.

**Existing data during an outage of the key management service.** What Anthropic had already stored stays as it was. It does become unreadable for a time: from the point at which the key stops working, Anthropic can't decrypt anything the key protects, and this lasts until the service can be reached again. The remedy is to restore access to the key management service.

**New records during that outage.** These fare differently. A record that Anthropic can't encrypt while the service is unreachable isn't kept. Ending the outage makes older protected data decryptable again, while the records dropped during it remain absent.

**Data under a revoked or disabled key.** Here the cause is the state of the key or of Anthropic's access to it. Revoking or disabling deletes no data, and Anthropic can't decrypt the protected data until the key is re-enabled or its access is restored. A small set of records stays outside the key.

**Retention while the key is off.** Retention periods continue to run for as long as the key is revoked or disabled. Suppose a key stays disabled for ten days: those ten days count toward each retention period just as they would with a working key, so disabling a key can't be used to extend how long data is held.